# Request shape for `thinking.block_binding.prefix_mismatch_behavior`

`thinking.block_binding.prefix_mismatch_behavior: "drop_block"` tells the Claude API to drop thinking blocks that fail the prefix check (earlier content changed) rather than return a 400 error. On preserved-thinking models such as `claude-sonnet-5-6`, it needs the header `anthropic-beta: thinking-binding-controls-2026-08-01` and `type` set to `"adaptive"`:

```json
{
  "thinking": {
    "type": "adaptive",
    "block_binding": {
      "prefix_mismatch_behavior": "drop_block"
    }
  }
}
```

Two situations call for removing the thinking by hand instead: the requests turn thinking off, or the change was the removal of a secret, personal data or injected text.